**Q: We leave `alwaysStartWithDefaultModel` off in Claude Desktop on 3P. If I move a new model to the top of `inferenceModels`, everyone's saved choice is safe, right?**

Not necessarily. With that key off in Claude Desktop on 3P (third-party), users keep their last model choice only until another model becomes the first entry of `inferenceModels`, the picker's model list. The next time they open Claude, the new first model replaces their picks, and they can pick again.

There are exceptions:

- If the new first model belongs to the earlier one's family, such as a newer Claude Sonnet, picks of other families stay.
- In Code, a folder keeps the model last picked there.
- A pick can also stay if the two names differ in more than the model, such as in `eu.`.